A practice manager has forked Claude for Financial Advisors and wants to add a new workflow of her own, complete with a document layout and some background notes. She needs to know where each piece belongs.

In Anthropic's plugin, such a workflow is a skill, and its contributing guide sets out these locations:

```
skills/<skill-name>/SKILL.md
skills/<skill-name>/templates/
skills/<skill-name>/references/
```

The skill itself is the `SKILL.md` file, which carries the same frontmatter as the existing skills: `name` and `description`. She should resist packing the description with detail. The guide says to keep it short because it is the trigger signal. Her layout and notes count as supporting material, which goes in the skill's `templates/` or `references/` folder.